During a burst of new agent sessions, a capacity planner wants to limit how many sandboxes his cluster sets up at the same moment.

`cma-dispatcher` (anthropics/anthropic-cli), which polls a CMA environment's work queue and gives each session its own sandbox pod, has a setting for this. It provisions at most `-max-concurrent-handoffs` sessions at a time. While that many handoffs are in flight, its loop does not poll the work queue.

```sh
cma-dispatcher serve -max-concurrent-handoffs 4
```

The environment variable `CMA_DISPATCHER_MAX_CONCURRENT_HANDOFFS` supplies the flag's default. The default value is `0`, which makes the dispatcher read the warm pool's replicas, or use 8 when that read fails. A handoff is the step of bringing a session to a running pod that collects its work item.